**`sandbox.filesystem` paths versus Read and Edit rule paths**

`sandbox.filesystem` paths in Claude Code follow standard conventions, so `/tmp/build` is an absolute path. Read and Edit permission rules use a different syntax, in which `//path` is absolute and `/path` is project-relative. The single-slash form therefore means different things in the two places. In a sandbox list, a path meant to be project-relative is written `./path` and not `/path`.